**What follows a `user.interrupt` event**

A `user.interrupt` event begins the process of stopping a running Claude Managed Agents session on Claude Models on Google Cloud (Anthropic managed), the Anthropic-run Claude API reached from a Google Cloud project. Once the event is sent, the session must not receive a `user.message` event. The caller then waits for the session's status to become `idle`. At that point the session can be archived or deleted, which is needed only when it has no further use.